An hour of retries hasn't cleared the 404 error that a language-tutoring platform's developer gets when asking the Claude API for the newest version of Anthropic's file of qualifying companies.

The call is `client.beta.user_profiles.eligibility_lists.list()` in the Python SDK, a beta request for the zero data retention (ZDR) eligibility list. A 404 here prompts two checks: that the company accepted the Platform Zero Data Retention terms, and that the credential belongs to the organization that serves its end customers (its client companies). Access can take a few minutes. If the error continues, or the request succeeds with an empty `data` list, the next step is the Anthropic account team.

One case needs no fix. If the platform's end customers apply to Anthropic directly, the platform doesn't get the list, and the 404 is expected.